**I added our office's IPv4 address to the Claude IP allowlist draft. That's where everyone works, so am I finished?**

Not yet. The allowlist (beta) covers your entire organization, so it needs every network that your servers, CI, and users connect from. Go through data centers, CI systems, other offices, VPNs, proxies, and the workers of any self-hosted sandboxes. For each one, list the public IPv6 addresses as well as the public IPv4 addresses, which applies to your office too. Gather all of them first to avoid a lockout. The check that runs when you save tests only your own current address, so it won't tell you about a network that you left out.